Each Sunday an amateur football league generates match recaps in bulk, resending saved Claude Sonnet 5.6 conversations whose scorelines were corrected after the fact. The developer watches the failure count to catch such mismatches, and it stays at zero.

These jobs run through the Message Batches API, which handles the history-editing check in its own way. That check flags thinking blocks (earlier model reasoning) produced before the system prompt, tool list or an earlier message changed. With `prefix_mismatch_behavior` unset, a batch drops the failing blocks or, on some models, can let them through, and the item does not fail. An item comes back `errored` only when the setting is `"error"`:

```
thinking.block_binding.prefix_mismatch_behavior: "error"
```

The field requires the beta header `thinking-binding-controls-2026-08-01`. Without the `"error"` setting, a clean failure count does not show that history was left unedited.